A schema property such as `plan_interest` reaches a Go field like `PlanInterest` through a matching `json` tag. With the Claude Go SDK and a raw schema for structured outputs (Claude's responses shaped by a JSON schema), the JSON has to be located before it is decoded: loop through `message.Content` from `client.Messages.New`, and use a type switch on `block.AsAny()` to catch the `anthropic.TextBlock` case. Decoding is then a call to `json.Unmarshal([]byte(variant.Text), &contact)`.

```go
type ContactInfo struct {
	Name         string `json:"name"`
	PlanInterest string `json:"plan_interest"`
}

for _, block := range message.Content {
	switch variant := block.AsAny().(type) {
	case anthropic.TextBlock:
		var contact ContactInfo
		json.Unmarshal([]byte(variant.Text), &contact)
	}
}
```